**`AllowAnthropicCMEKCrypto` alone doesn't cover a key that protects data**

Replacing the `AllowAnthropicCMEKCrypto` key policy statement with a version that lists workspace compartment IDs is how an AWS KMS key is limited to specific Claude Platform workspaces. One case calls for more than that swap. If the customer-managed encryption key (CMEK) already protects data, its key policy needs one more statement in addition to the replaced one.